**How to have Claude interview you about your research**

When a task depends on knowledge that is in your head, you can ask Claude to interview you and write down the answers, which removes the need to guess what context it requires. These steps follow "Let Claude interview you", a 7-minute lesson in AI Fluency for Scientists (beta) on Claude Academy. They assume a course chat in which Claude has already set up a folder and files for you, and a "sharing rules" file from lesson 5 that records what you are willing to share with an AI.

1. Open the course chat and attach the sharing rules file. Ask Claude for help if you can't find it.
2. Send this prompt:

```
Add the attached "sharing rules" file to my folder.

Then interview me so you can fill in the files you set up for me. Ask one question at a time, ten at most.

Then fill in the files and keep me updated on what you are doing.
```

3. Reply to each question as it arrives. Typing and speaking both work, and quick, rough answers are fine. Every answer should stay within your sharing rules.
4. Leave the chat and read the files yourself, without relying on the summary that Claude shows. On a Mac, use Finder; on Windows, use File Explorer; go to the folder and double-click each file. For a cloud drive such as Google Drive, open the drive in your browser and click each file in the folder.
5. If the folder's location is unclear, ask Claude: "Where exactly did you save my files? Give me the full location."